An operations lead at a logistics firm is deciding whether to pay for a second AI agent that critiques the first agent's output so the first can revise it. The extra step will cost more and take longer. Anthropic's article "Common workflow patterns for AI agents—and when to use them" (March 5, 2026) calls this an evaluator-optimizer workflow and states two conditions under which it works. First, there must be clear, measurable quality criteria that an AI evaluator can apply consistently. Second, the gap between first-attempt quality and final quality must be meaningful enough to justify the extra tokens and latency. The operations lead can check both. Can the standards be written so that an AI evaluator applies them the same way each time? Do revised outputs improve enough on first drafts to be worth the added tokens and delay?